**Telling gaps from balances at a glance**

Signed numbers in blue or red mark the two gap columns, Fiat gap and Token gap, while dim, unsigned numbers mark the On-chain and Calculated balances. An amber badge signals that a row has more than 0 pending transactions, and a "—" appears when it has none. To grab a wallet address, the user clicks the short address under the wallet name, which puts it on the clipboard and triggers a toast notification. These conventions govern the table in the dashboard of tres-recon-gaps, a TRES Finance plugin skill for Claude Code.